After a reload reports plugin load errors, Viktor, a site reliability engineer, wants to jump straight to the right screen in Claude Code instead of opening the plugin panel and tabbing across.

Three `/plugin` subcommands open specific tabs in an interactive terminal session:

```text
/plugin manage
/plugin errors
/plugin stats
```

`/plugin manage` opens the **Installed** tab. `/plugin errors` opens the **Errors** tab, but only in sessions where `/notifications` is available. `/plugin stats` opens the **Stats** tab in sessions where `/skill-doctor` is available.

If Viktor types `/plugin errors` and lands on the **Discover** tab, his session lacks `/notifications`. The same fallback applies to `/plugin stats` when `/skill-doctor` isn't available: the panel opens on **Discover**.